At startup, a comic-book cataloging service runs a small routine that tries to turn its configured model name into "the real, dated version" and logs a warning when it finds none. Since the move to `claude-opus-5-6`, the warning fires on every boot.

There is nothing to resolve. From the 4.6 generation on, Claude model IDs carry no date, and each dateless ID is its own pinned snapshot. The Claude API alias for such a model simply repeats the ID: for Claude Opus 5.6, both are `claude-opus-5-6`.

The routine reflects how older models work. For models before the 4.6 generation, the alias is a convenience pointer that resolves to the dated ID. The developer can keep the lookup for those earlier models and skip it for dateless IDs such as `claude-opus-5-6`, `claude-sonnet-5-6`, `claude-fable-5-2` and `claude-haiku-5-5`.